With buckets saved and the project enrolled, a platform's shell may still be acting as an admin. Creating end customers' user profiles for Enterprise Frontier Safeguards (EFS, in beta) on Claude Models on Google Cloud (Google managed) calls for either an `ant` CLI sign-in to the default workspace or another onboarding credential. Two leftovers from setup go first: the platform exits the `ant` admin profile and removes the environment variable holding the admin token, `ANTHROPIC_AUTH_TOKEN`.

```bash
unset ANTHROPIC_AUTH_TOKEN
```